For real traffic to benefit from a cache filled in advance, the warm-up call to the Claude API has to resemble the real calls where it counts. First, the cached prefix must end at content that both have in common, usually the system prompt or the tool definitions, so the `cache_control` breakpoint sits on the last such block. Second, values rendered into the prompt should be the same, or the stored entry may go unused. In a `max_tokens: 0` pre-warm, those values are the thinking configuration and `output_config.effort`.